**Order of calls when an MCP task needs input under SEP-2322?**

MCP proposal SEP-2322 (Multi Round-Trip Requests, created 2026-02-03) lays out six steps for its persistent, Task-based tool workflow:

1. The server sets the task status to `input_required` and can pause processing.
2. The client calls `tasks/get` and sees that status.
3. The client calls `tasks/result`.
4. The server returns an `InputRequests` object describing what it needs.
5. The client calls `tasks/input_response` with an `InputResponses` object and the `Task` metadata field.
6. The server resumes and sets the status back to `working`.

This is the design as accepted in the Final SEP; the current MCP specification governs any later changes.